# How to use list endpoints to settle a Claude Compliance API 404

A `not_found_error` on a single resource often leaves the cause open. For project documents and sessions, the Compliance API has a list call that narrows it down.

**1. Pick the list that matches the resource.**

```text
GET /v1/compliance/apps/projects/{project_id}/attachments
GET /v1/compliance/apps/sessions/local
GET /v1/compliance/apps/sessions/remote
```

The first shows a project's current attachments. The second covers local sessions, which run on users' machines, and the third covers remote sessions, which run in the cloud.

**2. Interpret an absence.**

- A project document that is missing from the attachments was deleted. If metadata is enough, look up its `claude_project_document_uploaded` activity record, which gives the uploader, the time, and the project. The record does not include the document's name.
- A local session that has dropped out of the list has aged past retention, or is otherwise no longer in an organization your key can read. Its transcript cannot be retrieved, so take the ID out of your queue.
- A remote session that is no longer listed has been deleted, and its transcript cannot be retrieved.

**3. For remote sessions, read `status` as well.** A listed session that is `pending` is worth retrying once it has left that status.

**4. Handle a local list call that itself returns 404.** When every local session call, the list included, answers `Local sessions are not available.`, nothing has been learned about individual IDs. Keep them queued and try again on the next scheduled run. If the response persists, contact your Anthropic representative and give them the `request-id` response header.